**What breaks if I take a self-hosted Claude Managed Agents server that uses WAG down to 0.16?**

Two things break, and both apply to any release numbered 0.17 or earlier. First, those releases have no workload authorization grants (WAG), the beta feature that lets your server get an OAuth access token for each agent. Such a release can't start while `agent_identity.wag` is set, so the setting has to come out of its configuration.

Second, that release refuses the `self-hosted-2026-12-01` beta on environment and skill requests. Have your clients stop sending that beta. In the grant setup for an agent, only the request that adds a `wag` credential to a vault needs it.